**Why do my self-hosted tool calls queue up instead of running in parallel?**

That is the default. When you serve managed-agents sessions from a self-hosted environment with the Anthropic TypeScript SDK's beta helpers, tool calls run one at a time. To change it, pass a higher `maxConcurrentCalls`, or pass `null` for no limit. The calls of different session threads then run concurrently.

Raising the limit puts a requirement on your code: your tools must be safe to call concurrently. Check that before you increase `maxConcurrentCalls`, for example by looking at whether a custom tool relies on state that a second, simultaneous call could change.